`recipients`, a list inside the `mail` settings of a self-hosted Claude Managed Agents server, works as one shared audience. Each risk detection email, whether it reports a paused agent or new high-risk sessions, is sent to every address in the list. The addresses are visible to one another, so each person who receives the email can see who else received it.